`/brand-voice:generate-guidelines` is a slash command in Brand Voice, a Tribe AI plugin for Claude Cowork. It generates comprehensive, LLM-ready brand voice guidelines from whatever sources the user provides: brand documents, conversation transcripts, a discovery report produced by `/brand-voice:discover-brand`, direct input, or any combination of these. Its argument is the set of sources, as the command's frontmatter shows:

```
description: Generate brand voice guidelines from documents, transcripts, discovery reports, or any combination
argument-hint: "<sources — documents, transcripts, or description of what you have>"
```